`requireCoworkFullVmSandbox` is a Claude Desktop managed configuration key described as "Require full VM sandbox." It was listed as deprecated under Claude Desktop v1.3036.0 (2026-04-16) in the configuration changelog, which tracks managed keys by release. That entry placed it under its deprecated heading and not in the table of baseline MDM keys, the names used for plist or registry deployment.